**`"defer"` on several tool calls in one response (Claude Code hooks)**

`"defer"` is a `permissionDecision` that a `PreToolUse` hook returns to pause a `claude -p` run at a tool call. When Claude makes several tool calls in one response and the hook defers more than one, at most one call stays pending: the first one deferred. The result's `deferred_tool_use` field names that call. Claude Code refuses the other deferred calls and tells Claude to make them again, and the hook runs again on each repeated call. Before v2.1.349, Claude Code kept one deferred call and didn't run the others.